The general counsel of a young software company is short on time. A review memo has marked an ownership clause in a contractor's statement of work as ambiguous, and he suspects the clause is fine. Why should a review tool raise something that may turn out to be harmless?

The ip-clause-review skill, part of the ip-legal plugin in Anthropic's claude-for-legal repository, answers with an analogy about doors. An unresolved allocation of intellectual property that gets signed is a "one-way door." According to the skill, the error surfaces later, in diligence, financing, or litigation. Flagging an ambiguous clause that turns out to be fine is a "two-way door," meaning the step can be walked back. Because the two mistakes are unequal, the skill tells Claude to flag such clauses for attorney review and lay out the factors cutting both ways instead of deciding silently.